**New build uploaded, `content_scan` is `null`. Promote or hold?**

You can promote it. `null` means there is no scan to check. For a pinned plugin in a Claude Enterprise Plugins API release pipeline, each build starts with recording the plugin's `latest_version_id`, followed by the upload:

```
POST /v1/organizations/plugins/{plugin_id}/versions
```

Next, check the new version's scan. Promoting (making the build the served version) is fine when `content_scan` is `null`, or when it is `completed` with `pass` or `warn`. Any other result, such as `fail` or `unknown`, means no promotion in this run; keep the version's ID. A run that promotes nothing still sets `served_version_id` to the version you want served, using an ID your pipeline saved.